**One slow attempt eats my whole deadline. Can I cut it short and let the retry run?**

*Go SDK for the Claude API, with only a context timeout so far.*

Add a per-attempt limit beside the context:

```go
ctx, cancel := context.WithTimeout(context.Background(), 5*time.Minute)
defer cancel()

message, err := client.Messages.New(
	ctx,
	anthropic.MessageNewParams{
		MaxTokens: 1024,
		Messages: []anthropic.MessageParam{
			anthropic.NewUserMessage(anthropic.NewTextBlock("What is a quaternion?")),
		},
		Model: anthropic.ModelClaudeOpus5_6,
	},
	option.WithRequestTimeout(20*time.Second),
)
```

The five-minute context covers the request and all of its retries, and its clock keeps running when the Anthropic Go SDK tries again. `option.WithRequestTimeout(20*time.Second)` applies to each attempt separately, so no single try can use more than 20 seconds of the overall five minutes.